**Extracting data from Commerce Layer history through MCP tools**

Pulling data out of an organization's order history, return history or cart history is the stated purpose of one MCP server in the Claude marketplace. According to the listing's own description, almost any kind of data from those three histories can be extracted. The route runs through the Commerce Layer Metrics API, which the server makes reachable as a set of tools. That server is the Metrics Local MCP Server, listed as Commerce Layer Metrics.